Internal Signals is the section of the business-pulse skill (Anthropic's Small Business plugin) that draws on team chat. If Slack is connected, it searches for urgent threads, meaning threads with @mentions or urgency signals in channels relevant to the owner, and for action items, meaning messages directed at the owner or tagged for follow-up. RingEx Chat, if connected, plays the same role through `read_team_chat`, which looks for escalation keywords and threads needing the owner. RingEx Chat provides chat only, with no call data.